**Teaching Claude Code a house style for release notes**

Priya maintains an open-source charting library. Every release, she explains to Claude Code how her notes should be grouped, worded and ordered, and she wishes the tool simply knew her method.

A skill solves this. In Claude Code, a skill is a file named `SKILL.md` that contains instructions. Once Priya writes her release-note method into that file, Claude adds it to its toolkit.

The skill can then start in two ways. Claude uses it on its own when it judges the skill relevant to the task at hand. Priya can also invoke it directly by typing a slash followed by the skill's name at the prompt. If she named the skill `release-notes`, she would type:

```
/release-notes
```